Some hookify rules need to prevent an operation or stop the session, while others only need to display a message and let the operation go ahead. The first outcome comes from the value `block` and the second from `warn`, which is the default. The frontmatter field that carries this choice in a hookify plugin rule file is `action`, as in:

```
action: block
```